`bash` commands issued by an agent in a self-hosted Claude Managed Agents (beta) sandbox are code on the worker's host, and they are treated like any other code there. A permission policy, the setting that determines whether the model's call to a tool runs, does not prevent them from directly reaching the code or credentials of a custom tool on that host. For a custom tool that needs `always_ask` or `auto`, the fix is to serve it from a process the sandbox has no access to.